Callum, a junior developer building an automated test step in TypeScript, has created the object holding his service's credentials, but he tried handing it to `Client` and is unsure where it belongs.

In the Model Context Protocol (MCP) TypeScript SDK, a client credentials provider, which authenticates an application without a user, goes to the transport as `authProvider`:

```typescript
import {
  Client,
  ClientCredentialsProvider,
  StreamableHTTPClientTransport,
} from "@modelcontextprotocol/client";

const provider = new ClientCredentialsProvider({
  clientId: "my-service",
  clientSecret: "s3cr3t",
  expectedIssuer: "https://auth.example.com",
});
const transport = new StreamableHTTPClientTransport(
  new URL("https://mcp.example.com/mcp"),
  { authProvider: provider },
);
const client = new Client(
  { name: "my-service", version: "1.0.0" },
  { capabilities: {} },
);

await client.connect(transport);
const tools = await client.listTools();
await transport.close();
```

The client connects through the transport, makes calls such as `listTools()`, and the transport is closed at the end. A `PrivateKeyJwtProvider` attaches the same way. The literal secret is a placeholder; real ones stay out of source code.